Offer and Accepted close out the six stages in the `recruiting-pipeline` skill of Anthropic's HR plugin, which is published in the anthropics/knowledge-work-plugins repository. Offer is described as extending the offer, and its key actions are the comp (compensation) package and negotiation. Accepted means the offer has been accepted, and its key action is the transition to onboarding. Offer follows the Debrief stage, where the team makes its decision.